**New pooled budget ignores earlier spending**

*I added a shared budget for one of our groups on Claude Enterprise halfway through the month. I thought it would include everything the team had spent since the month began, but it doesn't. Bug?*

It isn't a bug. A pooled budget, the single shared monthly budget that you can optionally give a group on an Enterprise plan, starts counting spend only after it is created. Whatever the group's members spent earlier in the month, before the budget existed, isn't counted against it.

The pooled budget also resets each month. In the month you create it, then, the total covers only the spend from creation onward.